Three strings are valid for the inference geo filter in the Claude platform's beta organization Analytics API. Two of them are `"us"` and `"global"`, and the remaining one is `"not_available"`. No other value, such as an additional region, is part of the set. The enumeration that defines these three choices is named `BetaAnalyticsInferenceGeoFilter`.